**Can I finish the work before answering the webhook?**

*My plan for a self-hosted Claude Managed Agents worker: the webhook arrives, I `await` the queue processing, then I respond. It seems tidy since the response means everything's done. Good idea?*

No. Draining the work queue means servicing session runs, and a session run goes on longer than the webhook delivery timeout allows. Acknowledge the `session.status_run_started` delivery first and let the drain continue as a background task. In Python, with `drain()` as your coroutine that polls the queue and passes each claimed item to `handle_item()`, the HTTP handler should end like this:

```python
asyncio.create_task(drain())  # not: await drain()
return {"status": "accepted"}
```

Your response then confirms only that the delivery was received. The process has to remain alive until the background drain completes.